Catching empty results early in a large funding query is the purpose of working in groups of 15–20 companies. With 50+ companies to cover, each group is checked on completion, and any company that came back blank goes through fallbacks before the work continues. Those fallbacks include trying the company's legal entity name or its `company_id`. This procedure is Rule 4 of funding-digest, the skill in S&P Global's partner-built plugin (anthropics/financial-services on GitHub) that turns recent funding rounds into a one-slide PowerPoint briefing.